`trajectory/scores.tsv` is a derived file in a hillclimb working directory (by default `.claude/hillclimb/<flow>/`), which holds the records of a loop that improves a Claude-powered app against a fixed eval. The report builder produces it, in either its full or lite form. For each case it holds the mean of the primary metric, and it has one column per round.